**I'm running the end-to-end eval from the Claude Cookbook's RAG notebook. What does the grader actually return for each question?**

The Claude Cookbook's Retrieval Augmented Generation (RAG) guide, published July 2, 2024, uses a judge model to compare each Generated Answer (what the RAG pipeline produced) with a reference Correct Answer. Claude 3.5 Sonnet was the judge in the recorded run. Its verdict has two parts inside `<content>` tags: an `<explanation>` with the reasoning, and an `<is_correct>` value of true or false. A shortened verdict looks like this:

```
<content>
<explanation>The Generated Answer is correct. It identifies both types of deltas that can be contained in a content_block_delta event: text_delta and input_json_delta.</explanation>
<is_correct>true</is_correct>
</content>
```